StackHawk API is a plugin listed in the Claude marketplace. Its job is to query the API of the StackHawk platform, and its listing names three uses for those queries: security posture reporting, findings analysis, and app management. The listing also says that the plugin guides agents through three parts of the work, which are authentication, data retrieval, and result presentation.